`deploy-cloudflare-workers.md` is a reference of the `build-mcp-server` skill in the mcp-server-dev plugin, from Anthropic's claude-plugins-official GitHub repository. It depends on two version-sensitive items. One is Cloudflare's `agents` SDK with its `McpAgent` API, and the other is the template path `cloudflare/ai/demos/remote-mcp-authless`. The plugin's `versions.md` lists each item in its own row, both with a last-verified date of 2026-03.